Two colleagues at a publishing house are comparing notes over lunch. Tobias administers the company's Claude Enterprise plan for editors, while Mei builds a manuscript tool on the Claude Platform. Both have heard that a company can bring an encryption key of its own for Anthropic to use, and each assumes that the option belongs only to the other's product.

They are both mistaken, because customer-managed encryption keys (CMEK) are available on Enterprise plans and also on the Claude Platform. A CMEK is a key that the organization provisions in its own cloud key service and that Anthropic uses to encrypt certain data in Claude. One condition applies to Tobias and Mei alike: availability is limited to eligible organizations. Being on an Enterprise plan or building on the Claude Platform is therefore the starting point, and the organization must also be eligible.